Anthropic Sandbox Runtime (`srt`) is labelled a beta research preview. It was developed for Claude Code to enable safer AI agents, and it is being made available as an early open source preview so that the broader ecosystem can build more secure agentic systems. The project warns that, as an early research preview, its APIs and configuration formats may evolve, and it welcomes feedback and contributions.